**We run Slack Enterprise Grid with several workspaces and two Claude organizations. If I restrict Claude Tag access in one organization, does that cover the whole Grid?**

It covers the workspaces paired to that organization. On a Slack Enterprise Grid, each workspace follows the Claude Tag access settings of the Claude organization it's paired to. Suppose one organization has **Restrict to roles with Claude Tag access** turned on and the other has it off. Workspaces paired to the first apply the role restriction, while workspaces paired to the second follow that organization's open setting. To restrict both sets, change the setting in each organization. A channel shared between workspaces that are paired to different organizations is a separate case.